To reproduce the value Zoom puts in the `x-zm-signature` header, a server joins the prefix `v0`, the request timestamp and the body with colons, giving `v0:{timestamp}:{body}`. That string is hashed with HMAC-SHA256 under the webhook secret, written in hex, and given the prefix `v0=`. A match with the header means the signature is valid. In JavaScript the message is built this way:

```javascript
const message = `v0:${timestamp}:${JSON.stringify(req.body)}`;
```

These steps make up `verifySignature` in the Zoom plugin's webhook server example, in Anthropic's knowledge-work-plugins repository.